A freelance developer is building a project starter as a Claude Code slash command. His draft choices each run to a full sentence, and some use shorthand that only he understands. He wants to know how to name them so clients can scan the list.

The plugin-dev plugin's command-development skill, in the anthropics/claude-plugins-official repository, gives guidance for option labels in AskUserQuestion, the tool that presents a question with selectable options. Its interactive-commands reference recommends labels of 1-5 words that are specific and descriptive, with no jargon that lacks context. The explanation belongs in the option's separate `description` field:

```typescript
{
  label: "JWT",
  description: "Stateless, good for APIs"
}
```

He shortens each label to at most five words, replaces his private shorthand, and avoids placeholders such as "Option 1", which the reference marks as not descriptive.